`verify <file>` is one of four calls made to the `ON_WORK_HOOK` program, the optional per-session policy hook in the anthropics/claude-quickstarts NVIDIA OpenShell demo. It runs before a stopped sandbox is restarted, before a running one is reused, and right after a new one is created. `<file>` contains the policy that the gateway, OpenShell's local service for creating sandboxes, reports for that sandbox. Exit 0 means use it. Exit 1 deletes it, `/workspace` included, and makes a new one, except that a new sandbox receiving 1 refuses the session. Any other code also refuses the session.